A consultant keeps a notes file of API quirks for his coding agent, and he stopped updating it after the first week. He also can't decide how much freedom to give the agent. Twilio's Michael Carpenter addressed both problems in his advice for a first serious Claude Code project. On knowledge, he says to document what burns you, automate what you forget, and build the flywheel before you need it, because the system that captures knowledge has to be lower-friction than the discipline it replaces. His own manual learnings file failed within four sessions, and he replaced it with hooks that write suggestions to a file Claude can read. On freedom, his rule is "Graduate trust with evidence, not hope." Start supervised, then increase autonomy one step at a time, with evidence at every stage.